When Marisol retired from the county library, two groups of colleagues each gave her Claude as a farewell present. She now holds two redemption links and plans to enter both in one sitting so that the time adds up into one long stretch.

That plan won't work. Each present is a Claude gift subscription, and recipients cannot redeem multiple gifts at one time or stack redemptions, meaning pile one redeemed gift on top of another. Marisol should pick one gift and redeem it on the web at claude.ai/gift/redeem. The choice deserves a look at the dates, since each previously purchased gift expires 365 days after its purchase date. Asking both groups when they bought their gifts tells her which one expires first.